Eight outputs define the finished work in one example prompt for a user-management API. The application itself is a complete Express.js app, backed by a PostgreSQL schema with setup scripts. Testing is served by a comprehensive test suite and a Postman collection. Documentation consists of a Swagger/OpenAPI spec and a README with setup instructions and usage examples. Docker configuration and example environment configuration files complete the set. These are the expected deliverables in the sample Claude Code REST API prompt from Anthropic's guide "Scaling agentic coding across your organization".